**What's the standard fix for bad p99 latency in a Claude agent? Timeout? Retry?**

No single fix is standard. On the Claude API, limits, retries and hedges are all levers for the slowest tasks (p99, the time within which 99 percent of tasks finish), and which one fits depends on why those tasks are slow. Pull the slowest recorded tasks and look at what happened in them before choosing. An agent loop that keeps making calls points toward a limit on calls, while replies that run long point toward a limit on tokens. A lever picked without that diagnosis may not address the cause at all.